To bring nonprofit research in Claude to a team, the owner of a Team or Enterprise organization works from the admin area. The owner opens Admin settings, goes to Connectors, and chooses Browse connectors. After locating Benevity and selecting it, the owner finishes with the option labeled Add to your team. That sequence sets up the Benevity connector, Claude's link to Benevity's nonprofit database.